**Q: We aren't a Python shop. Which part of the Claude chatbot in Anthropic's customer support agent guide should we rewrite in our own language?**

Port the `ChatBot` class. The guide puts it in `chatbot.py`, or the equivalent module in your language, and it encapsulates the interactions with the Anthropic SDK. The class needs two main methods:

- One calls the API to generate a message. The Python version names it `generate_message`.
- One processes each incoming user input. The Python version names it `process_user_input`.

The Python class also has a small helper, `handle_tool_use`, which runs the tool that Claude requested, and a constructor that creates the `Anthropic()` client and keeps the session state. The guide's user interface uses Streamlit, a Python framework, so that part is shown in Python only.